The settings button in voice mode on the Claude mobile app (iOS and Android) controls both the voice and the pace. It is in the bottom left corner of the screen while the user is chatting with Claude in voice mode, the beta feature for spoken conversations. Tap the button, then tap the preferred voice and pace.